A sales trainer wants to download his own Claude data and tells the operations lead, Fatima, that he remembers being able to do it himself. Fatima needs to know whether the organization changed that option. She uses the Claude Compliance API, calling `GET /v1/compliance/activities` and reading the `ClaudeOrganizationSettingsUpdated` activities, each of which lists changed settings in an `updates` array. The relevant type is `allow_member_data_export`, which records a change to the organization's per-member self-serve data export setting.

```json
{"type": "allow_member_data_export", "previous_value": true, "current_value": false}
```

`previous_value` holds the setting immediately before the change and `current_value` holds it immediately after. Each field is optional and is a boolean or null. An entry like the one shown would tell Fatima that the setting went from `true` to `false`.